`ant`, the CLI, cannot be used with Claude Models on Google Cloud (Google managed). That offering, which Google runs as part of Google Cloud's Agent Platform, falls outside what `ant` supports. Developers working with it call Claude through the Anthropic SDK, for example with `AnthropicVertex` in Python, or send cURL requests.